Turning article text into vectors for MongoDB vector search is VoyageAI's job in the Claude Cookbook's Claude and MongoDB RAG notebook (March 2024, Python). The text is sent to the `voyage-large-2` model with `input_type="document"`, and the notebook's `get_embedding` function returns `embedding.embeddings[0]` as the vector. The request goes through `vo.embed`, where `vo` is a `voyageai.Client` authenticated with the Colab secret `VOYAGE_API_KEY`.

```python
vo = voyageai.Client(api_key=userdata.get("VOYAGE_API_KEY"))
embedding = vo.embed(text, model="voyage-large-2", input_type="document")
embedding.embeddings[0]
```